When several machines should all have the same version of the Claude API's CLI, the install command can name that version. Pick a number from the releases page on GitHub (github.com/anthropics/anthropic-cli/releases) and add it to the usual curl line. For version 2.24.0 of `ant`, the pipe ends in `sh -s 2.24.0` rather than plain `sh`:

```bash
curl -fsSL https://platform.claude.com/install/ant.sh | sh -s 2.24.0
```